Months ago, Hannah, an operations coordinator, wrote standing guidance for Claude Cowork using its Global instructions, telling it to format everything as checklists. Now she has the new Claude experience, and she wonders where that text went and whether it still affects anything.

Once a user has the new Claude experience, Global instructions from Claude Cowork are part of Instructions for Claude, the account-wide setting applied to all conversations with Claude. Hannah's checklist rule now lives there.

She should open the setting and confirm it says what she wants. To do that, she clicks her initials in the lower left corner, selects "Settings," then "Your Claude," and reads the text under "Instructions." In the older Settings layout, she goes to "Account" and looks under "Instructions for Claude."